**Q: Quick check: in the TDengine IDMP Plugin, exporting a package and downloading an artifact count as different flows?**

Yes, they do. The idmp-data skill, the data import/export skill in the TDengine IDMP Plugin on the Claude plugin marketplace, is used to distinguish three flows: package export, artifact download and import. It also has three other listed uses. The skill inspects exportable root elements, it reviews import/export records, and it downloads artifacts. For import and export work in IDMP, idmp-data is the relevant one among the plugin's packaged skills.